**What changes when the import is a workspace and not a channel**

Bringing a Slack workspace's stored Claude Tag settings into Terraform uses the same procedure as for a channel: an `import` block, a plan that generates the configuration, a review and an apply. Two inputs differ. The address in the block refers to an `anthropic_beta_claude_tag_slack_workspace` resource, and the ID starts with `slws_` where a channel's starts with `slch_`. Claude Enterprise organizations get that ID from the beta Claude Tag API by calling List Slack Workspaces.